**What happens to MCP servers in Claude Code cloud sessions once our organization turns on `disableSideloadFlags`? Do the sessions refuse to start?**

They start. `disableSideloadFlags` is the managed setting that makes Claude Code reject flags like `--mcp-config`, and it usually causes an exit at startup. In a cloud session on v2.1.239 or later, Claude Code instead starts and ignores server-delivered `--mcp-config` entries. It also ignores server-delivered MCP updates mid-session, which is the path behind cloud session configuration and SDK `setMcpServers()` calls that reach those sessions.

Some entries are exempt both at startup and mid-session. These include in-process `type: "sdk"` entries, a Claude Tag session's Slack tools (which versions before v2.1.268 removed), and, on v2.1.301 or later, a self-hosted runner's repository tools.